**Get Plugin Usage: header and response shape**

Get Plugin Usage (`GET /v1/organizations/analytics/plugins`) is a beta organization analytics endpoint of the Claude API that reports per-plugin install and invocation usage. It accepts one optional header, `anthropic-version`. The response has two top-level fields. `data` is an array of `BetaAnalyticsPluginActivity` rows, sorted by plugin name by default. `next_page` is an opaque cursor for the following page and is null when no more results exist. To continue, send the cursor back in the `page` query parameter. The API key must carry the `read:analytics` scope.